`DELETE /v1/user_profiles/{id}`, the Claude API call that removes an end customer's user profile, should be retried when it returns a server error. The retry might come back with a `404`. In that sequence, the `404` is not a failure to handle: it means that the first delete went through despite the error you received, and the profile is already gone.